Enterprise Frontier Safeguards and Enterprise Data Controls each include Anthropic's approval for Access Transparency, the feature that logs human access to covered content by Anthropic personnel. That approval should be in place before an organization attaches a customer-managed encryption key (CMEK). An organization with neither offering asks its Anthropic account representative for it. Being approved does not, by itself, switch Access Transparency on.